A lab head preparing a group meeting wants to tell her students where AI actually gets used in research. So far she has only anecdotes from conference hallways, and she would like something firmer to put on a slide.

The Claude Academy course AI Fluency for Scientists (beta) cites a figure she can use, in its lesson "See how scientists are using AI." According to Anthropic's report on how researchers use Claude, four kinds of work account for about 80% of research sessions on Claude: coming up with ideas, gathering data, analyzing data, and writing. On her slide she should describe the number accurately. It is a share of research sessions on Claude, and the four categories together make up that approximate 80%.